**Do I have to build my own tooling to get Claude to produce slide decks and spreadsheets, or is something ready-made?**

Anthropic supplies four pre-built Agent Skills, packaged capabilities that Claude uses when relevant, and they're ready for immediate use:

- PowerPoint (`pptx`) builds presentations, edits slides, and analyzes presentation content.
- Excel (`xlsx`) creates spreadsheets, analyzes data, and generates reports with charts.
- Word (`docx`) creates documents, edits their content, and formats text.
- PDF (`pdf`) generates formatted PDF documents and reports.

For your case, `pptx` and `xlsx` are the ones to pick. In the Claude Messages API, list each Skill's `type` and `skill_id` in `container.skills` and include the code execution tool, whose container runs the Skills. These four document Skills aren't available in Claude Code.